After adding entries to her agent's remembered notes without trouble, Fatima, a contractor for a catering company, tries to fetch one entry back. She passes the container's ID first, just as she did when adding, and the lookup does not target the entry she meant.

The Anthropic TypeScript SDK's beta resource for memories inside a memory store expects a different first argument here. `client.beta.memoryStores.memories.retrieve`, `update` and `delete` all take the `memoryID` first, not the `memoryStoreID`. They send GET, POST and DELETE respectively to /v1/memory_stores/{memory_store_id}/memories/{memory_id}.

```ts
const memory = await client.beta.memoryStores.memories.retrieve(memoryID, { ...params });
const changed = await client.beta.memoryStores.memories.update(memoryID, { ...params });
const removed = await client.beta.memoryStores.memories.delete(memoryID, { ...params });
```

Retrieve and update each return a `BetaManagedAgentsMemory`, while delete returns a `BetaManagedAgentsDeletedMemory`.